**CORS for connectors in Claude for M365**

CORS headers determine whether a connector (a remote MCP server) can be used from the Claude for M365 add-ins on Bedrock, Vertex AI, Foundry, or an LLM gateway. Each request to the connector has the origin `https://pivot.claude.ai`, and the browser throws away any response that arrives without those headers. Claude Desktop and Claude Code don't enforce CORS, so a server that works in them can still fail in the add-in.